**Worked example: what a hedge adds to a Claude API workload**

Suppose a team has 1,000 recorded tasks from a read-only lookup service built on the Claude API. The numbers here are illustrative. The team wants to bound the slowest tasks with hedged requests: when a task passes a deadline, the code launches a second attempt and keeps the first result to arrive.

The safety check comes first. A lookup changes nothing, so running it twice is harmless, and hedging is allowed. An operation that is unsafe to repeat would be ruled out at this step.

Next is cost. The recordings show that 50 tasks ran past 20 seconds and 200 ran past 10 seconds. With a 20-second deadline, 50 tasks pay for an extra attempt, which is 5 percent of the total. With a 10-second deadline, 200 tasks do, which is 20 percent. Cancelling the slower attempt reduces what each of those tasks pays, but the extra spending still grows with the share of tasks reaching the deadline.

Then the team asks why the 50 slowest tasks were slow. Say 35 stalled or happened to sample a slow path, while 15 were simply long jobs. The hedge is expected to help the 35, since stalls and sampling variance are where a fresh attempt has a chance to finish sooner. For the 15 long jobs, the second attempt is long too, so they pay for it with little prospect of finishing earlier.

The team chooses the 20-second deadline for a trial and judges the result on the slowest tasks.